**Q: What are the valid permission mode strings in the Python Agent SDK?**

There are six. The Python Agent SDK (`claude-agent-sdk`) defines `PermissionMode`, the type that controls tool execution, as a `Literal`:

```python
PermissionMode = Literal[
    "default",
    "acceptEdits",
    "plan",
    "dontAsk",
    "bypassPermissions",
    "auto",
]
```

You pass one of these strings as `permission_mode` in `ClaudeAgentOptions`, for example `ClaudeAgentOptions(permission_mode="acceptEdits")`. A subagent defined with `AgentDefinition` takes the same type through its camelCase `permissionMode` field. The multi-word values are camelCase even in Python, so write `"acceptEdits"`, `"dontAsk"` and `"bypassPermissions"` exactly as shown. Use `"bypassPermissions"` with caution, because it bypasses most permission checks.